Suppose one team in an organization needs Claude Code values that differ from everyone else's, such as another list of allowed models. A single deployed file can't do that, since its values hold for all machines and accounts that receive it. The administrator sends that team a separate `managed-settings.json` file or profile. On an Enterprise plan, the alternative is a group-specific configuration in server-managed settings.